An operations engineer at a logistics-planning company is tidying app settings. She considers clearing a workspace choice and switching off an option she doesn't recognize. The app has been locked down so that customers are billed only through their own credentials.

Either change would cause an outage. The app uses Linked billing (Claude Platform OAuth, beta) with operator-only authentication turned off, meaning the operator service account can't bill customers alone. Every request that bills a customer then relies on an OAuth access token that lasts at most 1 hour and must be refreshed.

Anything that stops refreshes, such as turning off **Offline access** or clearing the app's default workspace, makes every customer's requests fail as their access tokens expire. The token store matters as much: if the company loses one customer's refresh token, it can't bill that customer until they link again.